To open an investigation matter in the Employment Counsel plugin (`employment-legal`) from Anthropic's claude-for-legal repository, Claude runs Mode 1 (Open) of a reference skill called `internal-investigation`. Before loading that reference skill, it reads the plugin configuration kept at `~/.claude/plugins/config/claude-for-legal/employment-legal/CLAUDE.md`. This sequence, with configuration first and Mode 1 second, is what the `investigation-open` skill instructs.